A freelance developer named Tomás is building an event listener for a tutoring company that runs its lessons on Zoom. He has created an app with Zoom but cannot remember which two values his code must have before anything connects, or where to copy them from. According to the websockets skill of the Zoom plugin for Claude (a partner-built plugin in anthropics/knowledge-work-plugins), the two required keys for a Zoom WebSockets integration are `ZOOM_CLIENT_ID` and `ZOOM_CLIENT_SECRET`. The first is the OAuth app identity used for WebSocket subscriptions. The second is the OAuth app secret.

Both sit in the same place. Tomás opens Zoom Marketplace, goes to his OAuth app, opens App Credentials, and puts the two values in his `.env` file under those exact names. The skill marks each of them as required with a plain "Yes".